A genealogy site wants a search box over the family notes its research agent has saved. To build the index, the developer lists the notes and then makes a separate request per note to be sure of getting its text, which multiplies the number of calls.

The list call can carry the text. In Claude Managed Agents memory stores (beta), each note is a memory, and the list endpoints accept a `view` parameter with two values, `"basic"` and `"full"`. It controls whether each memory's `content` field is populated. The indexer asks for the full view:

```
GET /v1/memory_stores/{memory_store_id}/memories?view=full
anthropic-beta: agent-memory-2026-07-22
```

A page on the same site that has no use for the note bodies can pass `view=basic` instead. ListMemories can also return `MemoryPrefix` items alongside `Memory` items, so the indexer should check each item's type before it reads `content`.